**Pitfall: the background retry that undoes an organization move**

Suppose an app on Linked billing (Claude Platform OAuth, a Beta Service that can change and might not suit production) moves a customer's billing to another of their Claude organizations. The move needs an unlink first, because until then the approval page lists only the organization already linked. The app can omit that step if the customer has unlinked it on their Linked platforms page.

Here the customer hasn't, so the app calls `POST /v1/user_profiles/{id}/unlink` and gets a `503`, which means that only some connections might have ended. A background job queues retries. Meanwhile an Admin of the other organization approves with the same user profile and scope, and the app exchanges the code.

The queued retry is now harmful:

- **Within a day of the first request,** it finishes the unlink and also ends the new connection. The endpoint ends every connection of the app on the profile, just like a revocation with `user_profile_id`.
- **After a day,** it can return `200` with an empty `revoked_connection_ids`, the same answer as when nothing was active. It doesn't revoke what's left of the connections that the failed request ended, which can retain OAuth tokens or billing access.

Instead, send `auth.claude.com` a revocation request for each `connection_id` stored before the failure. It targets a single connection, works at any time and spares the newer one.

Finish the move by storing the new `connection_id` in place of the old one, plus new OAuth tokens if the app uses them. The profile shows **Linked** through the other organization, and the first organization's spend cap doesn't follow. Customer-billed requests are refused between the unlink and the code exchange, so begin only when an Admin or Billing member is ready.